**`federation.rules.workspaces.list` and `add` (Anthropic TypeScript SDK, beta)**

`client.beta.organization.federation.rules.workspaces` manages the workspaces of a federation rule. Its `list` method sends GET /v1/organizations/federation_rules/{federation_rule_id}/workspaces and returns a `BetaFederationRuleWorkspacesPageCursor`. Its `add` method sends POST to the same path and returns a `BetaFederationRuleWorkspace`. Both of these beta methods take the rule's ID, `federationRuleID`, as their first argument and a parameters object as their second.

```ts
client.beta.organization.federation.rules.workspaces.list(federationRuleID, { ...params });
client.beta.organization.federation.rules.workspaces.add(federationRuleID, { ...params });
```